**Our models already carry OpenAPI annotations for our REST docs. Can the Claude Java SDK use those for structured outputs, or is it Jackson only?**

It reads Swagger Core (OpenAPI 3) annotations too. `@Schema` and `@ArraySchema`, from `io.swagger.v3.oas.annotations.media`, add type-specific constraints to the JSON schema that the SDK derives from a class.

```java
import io.swagger.v3.oas.annotations.media.ArraySchema;
import io.swagger.v3.oas.annotations.media.Schema;

static class Article {
    @ArraySchema(minItems = 1)
    public List<String> authors;

    @Schema(format = "date")
    public String publicationDate;
}
```

Review existing annotations before reusing them. Structured outputs support only a subset of JSON Schema, and the Java SDK doesn't transform schemas, so its local validation rejects unsupported constraint keywords. Constraint values aren't checked locally. Where a Jackson annotation sets the same schema field, Jackson takes precedence.